Agents at a utility company's help desk move between several customer conversations, and Keisha is building a small tool for them inside the Zoom client. She needs to decide how the tool should remember what belongs to which conversation.

For a Contact Center app in the Zoom client, the Contact Center Integration guide in the Zoom plugin for Claude (in anthropics/knowledge-work-plugins) says to use engagement APIs and events and to keep state by `engagementId`, the identifier of a Zoom Contact Center engagement. In practice, Keisha stores each piece of her app's data under the `engagementId` it belongs to and responds to engagement events. This fits the guide's architecture, which includes handling context switches and persisting engagement-scoped workflow state. The guide lists `zoom-apps-sdk` as the skill for this kind of app.